"Faster" can mean a shorter wait for the first token or more output tokens each second, and Claude Platform keeps those two apart when it explains the gains of fast mode. A team estimating the value of this Claude API feature also needs its price, which tokens are billed at that price, how it interacts with caching, and the fallback pattern. The fast mode page has those details: `https://platform.claude.com/docs/en/build-with-claude/fast-mode.md`.